Commands that an agent runs in its sandbox can send network requests no matter which sites the web fetch tool is permitted to open. In Claude Managed Agents (beta), restricting `web_fetch` to `help.example.com` through `allowed_domains` leaves the `bash` tool unaffected. The control that narrows what `bash` can reach belongs to the environment: `networking.type` set to `limited`, with an `allowed_hosts` list holding only the hosts that are needed. It is configured in addition to the tool's domain list.